Repeated `build.ninja` dirty/regeneration failures, or similar CMake and Gradle errors in native modules, can point to a deep folder path when a Zoom Video SDK React Native app is built for Android on Windows. Relocating the project to something short such as `C:\temp\rn-video-sdk-example`, then cleaning the Android artifacts and rebuilding from that shorter path, is the documented remedy. It comes from the "Common Issues" guide in the video-sdk skill of the Zoom plugin for Claude, in anthropics/knowledge-work-plugins.